An app for used-car listings sends sellers' photos, typically 2,000 by 1,500 pixels, to Claude for automatic captions. After a move from Claude Haiku 4.5 to Claude Haiku 5.5, the developer sees the token count for each photo jump.

The two models sit in different image tiers, which set the size above which an image is downscaled. Images are counted in visual tokens.

| Model | Tier | Downscales above |
| --- | --- | --- |
| Claude Haiku 5.5 | High-resolution | 2,576 pixels on the long edge or 4,784 visual tokens |
| Claude Haiku 4.5 and earlier Haiku models | Standard | 1,568 pixels on the long edge or 1,568 visual tokens |

Since the limits are higher on Claude Haiku 5.5, large images can cost more tokens there. A photo of 2,000 by 1,500 pixels uses about 2.5 times as many visual tokens as on Claude Haiku 4.5, so the developer should recompute the app's cost estimates with the new counts.